# Two ways to deliver a tool parameter: a textbook passage

Every streamed tool call on the Claude API involves a trade between checking and speed. A tool's *input* is the JSON object of parameters that Claude writes when it calls the tool, and the API can deliver that object in either of two ways.

In **buffered streaming**, the API holds each parameter value, validates it, and then streams it back. A parameter holding a whole document or a block of code stays invisible until Claude has written all of it.

In **fine-grained tool streaming**, the API skips both the buffer and the JSON validation. Fragments flow from the moment Claude begins the parameter, and they are typically longer, with fewer breaks in the middle of words. Latency-sensitive applications get their first fragment sooner. In exchange, the client may receive partial or invalid JSON.

The mode is chosen tool by tool, through the optional `eager_input_streaming` field on a user-defined tool:

| Field value | Mode |
|---|---|
| `true` | Fine-grained |
| `false` | Buffered, even when the beta header is sent |
| Unset | Buffered, unless the request sends the `fine-grained-tool-streaming-2025-05-14` beta header, which makes it fine-grained |

The field is half of the setup. The request itself must also have streaming enabled, and each tool that needs unbuffered input carries its own `eager_input_streaming: true`.

Fine-grained tool streaming is a stable feature on seven platforms: the Claude API, Microsoft Foundry, Claude Platform on AWS, Amazon Bedrock, Amazon Bedrock (bedrock-runtime), and both the Anthropic managed and Google managed versions of Claude Models on Google Cloud.